A trusted organization in Claude Managed Agents (beta) is one whose credentials are allowed to work in your sandboxes, and that access carries risk: malicious sandbox code can send your data to it. Add an organization only if you trust it with everything your sandboxes contain. Calls made with its credentials follow its own data retention, encryption and region settings. The agent's tool settings, approvals and budget have no effect on those calls.